**Could our EFS bucket use the multi-region KMS key that lives in our central AWS account?**

That key doesn't fit. When you build Enterprise Frontier Safeguards (EFS, in beta) customer-owned storage with your own tooling, the key has to match the one in the CloudFormation template from the Claude Console's **Connect storage** dialog. It must be single-region and symmetric, have rotation turned on, sit in the same AWS account and region as the bucket, and carry the template's key policy.

**Test setup** won't police most of this for you. For the key, it only confirms that Anthropic can use it through Amazon S3. The key policy and settings such as rotation go unchecked, so compare them with the template yourself.